A localization platform translates product manuals with several subagents per session. One translation came back odd, and the developer's notes do not show what that subagent's agent looked like, what state it is in or how much it consumed. He has been copying such details into his own table by hand.

One request to Claude Managed Agents (beta) returns them. A thread is a subagent's event stream in a multiagent session, and GetThread retrieves one:

```
GET /v1/sessions/{session_id}/threads/{thread_id}
```

The thread carries five fields he can read: `agent`, which is a snapshot of the agent, plus `status`, `parent_thread_id`, `stats` and `usage`. The SDK call is `client.beta.sessions.threads.retrieve` in Python and TypeScript, or `client.Beta.Sessions.Threads.Get` in Go. Over raw HTTP, the request needs `anthropic-beta: managed-agents-2026-04-01`.